**`ActionInstance` interface**

`ActionInstance` represents one concrete action in the Claude Agent SDK email-agent demo (TypeScript). The agent creates it during a conversation by providing parameters to a template. `label` is the button text that the agent generates, `templateId` refers to the template, and `params` is passed to the template's handler function. `description` and the button `style` are optional.

```typescript
export interface ActionInstance {
  instanceId: string;
  templateId: string;
  label: string;
  description?: string;
  params: Record<string, any>;
  style?: "primary" | "secondary" | "danger";
  sessionId: string;
  createdAt: string;
}
```